**`claude-opus-4-5` and `claude-opus-4-5-20251101` are deprecated**

`claude-opus-4-5` and `claude-opus-4-5-20251101` still appear among the model strings for Create Agent (`POST /v1/agents`), the beta Claude API endpoint for Claude Managed Agents, but both are marked deprecated. They will reach end-of-life on January 22, 2027. Anthropic asks users of either identifier to migrate to `claude-opus-5-5`.

```json
{"model": "claude-opus-5-5", "name": "Migrated agent"}
```